In Yuki's manual viewer, Claude's references always light up one paragraph too many. A reference meant for the third paragraph highlights the fourth as well, and she suspects an off-by-one error in her loop.

She is working with `content_block_location` citations from the Claude Messages API, which point at a range of blocks in the cited document's `content` array. `start_block_index` is the 0-based index of the first cited block. `end_block_index` is also 0-based but exclusive, meaning that the block at that index is not part of the citation. It is always greater than `start_block_index`, and a citation of one block has `end_block_index = start_block_index + 1`.

The third paragraph alone therefore appears as `start_block_index` 2 with `end_block_index` 3. Yuki's loop included the end value, and stopping just before `end_block_index` fixes the highlight.